**A score that someone will base a deploy on**

To carry weight in a deploy decision, the score from a Claude app's eval has to be believed by the person making that decision. Belief comes from having read the test cases and recognized them as the right ones. A runner and grader can work flawlessly, yet if the owner never saw what they were run on, the output tends to be disregarded in practice. For that reason, building stops once the cases are gathered and resumes only after the owner looks and says yes. This step is the input sign-off.